A game studio uses the Claude API to write background chatter for townspeople. Lines that are a little less polished would be fine if they arrived much sooner, but the designer wants to see the trade before choosing. The `/claude-api latency-optimize` workflow handles this through its question "How much can quality drop?", where the studio picks "Allow a quality drop" instead of the default "No drop".

With that setting, the workflow also keeps faster changes that score lower on the project's eval (its scored quality test), as a smaller model or a lower effort level might. It reports each change's score and time beside today's score and time. The developer then picks what to apply, and if that final question goes unanswered, nothing is applied. The setting depends on having an eval, because without one the workflow skips the quality question.